# Questions and answers: Claude Code versions and mod hook fields

Mods extend Claude Code with hooks, JavaScript event handlers that receive an event object `e` and a `next` function. Several fields they read depend on the installed Claude Code version.

**Can a mod alter text other than the user's prompt?**
Yes. Besides `prompt.submit`, there is `prompt.section`, which covers each section of the system prompt, `prompt.context`, which covers the context that accompanies the first message, and `skill.prompt`, which covers a skill's text.

**How does a `skill.prompt` hook know where a skill came from?**
It reads `e.pluginName` and `e.path`, which name the plugin or file behind the skill. Both require Claude Code v2.1.299 or later.

**What else arrives with v2.1.299?**
`e.command`, which a `prompt.submit` hook checks so that it skips rewriting `text` for commands, and `turn.start` firing for a subagent's turn with `e.agentId` set.

**Why does `yield* next({ ...e, model: 'haiku' })` fail with a model error?**
That call, made in a `turn.step` hook just before a request goes to the model, switches the request to a different model. Versions before v2.1.309 sent the alias out unchanged. Update to v2.1.309 or later, or supply a full model id.

**Why is `result.serverToolUses` missing in my `turn.step` hook?**
There are two possible reasons. The field requires v2.1.290 or later, and it's left out whenever the response contains no tool calls that the API ran itself.